**Q: How do I keep track of champions leaving for other companies? Can the Common Room plugin check that on a schedule?**

Use the `watchlist` skill in the Common Room plugin for Claude; the plugin's README says it works well as a scheduled run. It sweeps your accounts and champions for whatever changed since the last check: intent spikes, new people engaging, buyers who left and champions who moved to a new company.

When a champion has moved, `watchlist` scores the new company against your ICP (ideal customer profile). It then ranks what to act on and hands the follow-up to research, outreach or Contact Actions, the plugin's skill for enrolling, listing or exporting contacts. Asking "What changed on my accounts" or "what should I work on today" starts it.